**Q: We can't decide whether our product is a plain generic filing or a 505(b)(2). Does the clinical-trial-protocol skill point to anything for that, and how are its drug resources organized?**

A: It does. The drug/biologics resource table in the clinical-trial-protocol skill (anthropics/healthcare repository) has an entry called "505(b)(2) vs ANDA", which links to FDA guidance on determining whether to submit an ANDA or a 505(b)(2) application, and it is listed for pathway selection. The table groups FDA resources by the IND (Investigational New Drug) process and four application pathways: NDA (New Drug Application), ANDA (for generic applications), 505(b)(2) and BLA (Biologics License Application). The skill's README states that its output is not medical, legal or regulatory advice.